The integrator prompt in Anthropic's Clinical Trial Forecast skill instructs its agent to rewrite `knowledge/{{section}}.md`, the synthesis file for one report section. The rewrite has to be "a complete, self-contained, well-cited synthesis (<= 1500 words + tables)". Four things belong in it: what is now believed, the numbers that support that view, the points where sources disagree, and what remains open. The prompt is stored at `clinical-trial-forecast/prompts/integrator.md` in the anthropics/life-sciences repository.